The Zoom App Marketplace, at marketplace.zoom.us, is where Zoom apps are created and managed, according to the `build-zoom-team-chat-app` skill in the partner-built Zoom plugin for Claude. For help, the same skill directs developers to the Developer Forum at devforum.zoom.us, where they can ask questions, and to Developer Support at devsupport.zoom.us, which is the official support channel. The skill is published in Anthropic's `knowledge-work-plugins` repository.